**Two spans with the same name, one inside the other**

*I see `anthropic.sessions.events.send` nested under another `anthropic.sessions.events.send` in a Claude Managed Agents trace. Who emits which?*

Check the span kind. The outer span, with the kind CLIENT, comes from the Anthropic SDK running in your application. The inner one, with the kind SERVER, comes from the Claude API and is a child of the client span with the same name. You get the same pairing for `anthropic.sessions.events.stream` and `anthropic.sessions.events.list`. The SDK also emits `anthropic.custom_tool_use`, the span for running your custom tool. Client spans and custom tool spans both require OpenTelemetry SDK tracing to be set up. To have a request's SDK and API spans in one trace, set up both SDK tracing and API tracing.